**When the Zoom plugin's JavaScript example adds events to a webhook subscription, it sends the full list rather than only the new ones, doesn't it?**

It does. The example in the partner-built Zoom plugin, in Anthropic's knowledge-work-plugins repository, passes the existing events together with the new ones. It makes an axios `PATCH` to `https://api.zoom.us/v2/webhooks/options`, sending `{ events }` with an `Authorization: Bearer` header that carries the access token and with `Content-Type: application/json`.

```javascript
async function updateWebhookSubscription(accessToken, events) {
  const response = await axios.patch(
    'https://api.zoom.us/v2/webhooks/options',
    { events },
    {
      headers: {
        'Authorization': `Bearer ${accessToken}`,
        'Content-Type': 'application/json'
      }
    }
  );
  return response.data;
}

await updateWebhookSubscription(token, [
  'meeting.started',
  'meeting.ended',
  'recording.completed',
  'user.created',  // New event
  'user.deleted'   // New event
]);
```